When is an application built by the Long-Horizon Coding Agent Demo finished? Its build plan is meant to answer that along five lines. Required features must work. Responsiveness, transitions and feedback make up the user experience. TypeScript strict mode, an absence of console errors and passing tests make up technical quality. The visual design should follow the plan's aesthetic guidelines, and the build should complete cleanly without warnings. The plan's author writes these under `<success_criteria>`, following `prompts/BUILD_PLAN_TEMPLATE.md` in anthropics/riv2025-long-horizon-coding-agent-demo, the unmaintained, archived repository made for the AWS re:Invent 2025 demo.